Verifying that Claude's earlier reasoning outlives a summary takes a small test conversation with thinking enabled, run on a model with the preserved-thinking prefix check, like Claude Fable 5.1. Have the Claude API compact the older part, leaving out one or more turns, at least one containing a thinking block. The follow-up request opens with the compaction block, continues with the retained turn and ends with a fresh `user` message. So that an invalid block fails the request with a 400, give `thinking.block_binding.prefix_mismatch_behavior` the value `"error"`. Send both beta headers, `compact-2026-09-04` and `thinking-binding-controls-2026-08-01`.